**`auth.static_bearer` in `anthropic_beta_vault_credential`**

`auth.static_bearer` is one of the nested attributes of a vault credential's authentication configuration in the `anthropic_beta_vault_credential` data source of the Anthropic Terraform provider (public beta). It exposes a single read-only attribute, `mcp_server_url`. That attribute is a String marked Sensitive, and it holds the URL of the MCP server that the credential authenticates against.

```
auth.static_bearer
  mcp_server_url (String, Sensitive)
```